**Q: `certificates.setupTokenSecret` in my MCP tunnel's Helm values now refers to a Secret that no longer exists. Will the next upgrade break unless I strip that line?**

Leave the value where it is. On a Helm install of a Claude Enterprise MCP tunnel, later upgrades and syncs work without the Secret, so the install's `certificates.setupTokenSecret` value stays in place after you delete the stored setup token like this:

```bash
kubectl -n mcp-tunnel delete secret tunnel-setup
```

Use your install's name instead of `mcp-tunnel` if it differs. The step that still needs attention is revocation. Deleting the Secret leaves the setup token valid, so ask an Owner to revoke it under **Setup tokens** on the tunnel's page if that hasn't been done.